Two colleagues at a fund administrator disagree about a rollout. Tomás, an accountant, wants an assistant he can install and use himself. Wen, a platform engineer, wants the same logic running behind the workflow engine that her team already operates. They worry that they will end up maintaining two versions.

The anthropics/financial-services repository, called Claude for Financial Services, removes that worry, because everything in it is available two ways from one source. Tomás can install it as a Claude Cowork plugin. Wen can deploy it through the Claude Managed Agents API behind the firm's own workflow engine. The README puts it this way: "Same system prompt, same skills — you choose where it runs." Both routes draw on identical instructions and skills, so the decision between them is about where the agent runs.